Five teams at a farm-equipment dealer share one admin key for their automation. The parts manager entered the supplier-catalog password by hand in claude.ai so that Claude could use it from Slack, and assumes that scripts can't touch something a person added.

They can. The password is a credential in a Claude Tag Bundle, which holds credentials for outside services. Through the Claude Tag API (beta, Claude Enterprise organizations only), any key with the `write:claude_tag` scope can update or delete credentials that people added. The exception is a read-only credential, whose `read_only` field is `true`; the API can't update or delete those.

The dealer should limit who holds an Enterprise Admin API key with `write:claude_tag`. A team that only lists or audits credentials needs `read:claude_tag`, the scope for reading. A mistaken deletion can't be undone.